**Still pinned to 4.x models because our prompts were tuned on them. On Foundry hosted on Azure, is the whole 4.x line good for adaptive thinking?**

Only Claude Opus 4.8 is. Microsoft Foundry (hosted on Azure) lists it as the single 4.x-generation model for adaptive thinking through the Messages API. Adaptive thinking means that Claude determines for each request whether to think and how much. Claude Opus 4.7, Claude Opus 4.6, and Claude Sonnet 4.6 do not appear on the Azure-hosted list. Those three are listed for Microsoft Foundry (hosted on Anthropic), so that option fits if you need one of them. On Azure hosting, the other six listed models are Claude Opus 5.5, Claude Opus 5, Claude Sonnet 5.6, Claude Sonnet 5.5, Claude Sonnet 5, and Claude Haiku 5.5.